# How to package a custom skill for Claude as a ZIP file

A custom skill is a folder containing a `SKILL.md` file of instructions, plus optional scripts and reference files, that Claude loads when a task matches the skill's description. When you package it as a ZIP for upload, the skill directory itself must be the top level of the archive. A correct `my-skill.zip` contains `my-skill/SKILL.md` and `my-skill/scripts/`.

**1. Compare the folder name with the frontmatter.** The YAML frontmatter at the start of `SKILL.md` has a `name` field. The directory must carry that same name before you zip it, so `name: my-skill` belongs in a folder called `my-skill`.

**2. Zip from one level up.** On systems that have the `zip` command, such as macOS and Linux, move to the folder that contains the skill directory and run:

```bash
zip -r my-skill.zip my-skill/
```

Running it from the parent is what puts the directory at the top of the archive. In any other ZIP tool, select the skill folder and compress that, not the files within it.

**3. Inspect the result.**

```bash
unzip -l my-skill.zip
```

Look for the `my-skill/` prefix in front of `SKILL.md`. A bare `SKILL.md` means the archive holds the folder's contents instead of the folder, and you need to zip again from the parent folder.

**4. Check the contents separately.** The listing shows only how the archive is laid out. To examine the skill itself, run `skills-ref validate` or `claude plugin validate`, or ask Claude to review the folder against the Agent Skills specification, the standard that skills follow.